A credit analyst reviewing a sponsor's software deal worries that a few large clients might account for most sales, and that one-off projects may be counted alongside repeat income. The unit-economics skill in the private-equity plugin of Anthropic's anthropics/financial-services repository lists revenue quality metrics that address both concerns. Besides a bridge from beginning to ending annual recurring revenue (ARR), it calls for four views:

- ARR by cohort: a vintage analysis of how each annual cohort retains and grows.
- Revenue concentration: the top 10/20/50 customers as a percentage of total.
- Revenue by type: recurring vs. non-recurring vs. professional services.
- Contract structure: the distribution of annual contract value (ACV), the multi-year percentage and the auto-renewal percentage.

Revenue concentration speaks to the analyst's first worry, and revenue by type to the second.